A size cap that still removes media from earlier turns is a known, unfixed history edit. On a Claude API model with preserved thinking, Opus 5.5 for instance, it makes thinking blocks after the edit point mismatch their conversation. If production were told to fail on mismatches, requests replaying those blocks would be rejected. Until every measured cause of this kind is fixed, production must not use the failing value, `"error"`, for `prefix_mismatch_behavior`; that value can run in CI meanwhile.